A researcher at a small nonprofit has a pile of survey answers she wants Claude to sort and summarize. Nobody is waiting on the results, so she doesn't need each answer back the moment she sends it. Cost matters more to her than speed.

Anthropic built the Message Batches API for this kind of job. It was introduced on the Claude Platform on October 8, 2024, as a way to process large volumes of queries asynchronously at lower cost. "Asynchronously" means the queries are handed over together and the results are collected later, not returned in real time. Anthropic aimed it at tasks that aren't time-sensitive, and said batching makes such work more efficient and cost-effective. For the researcher, that means sending the survey answers as a group and coming back for the summaries.